**Q: I'd like a record of which files Claude touches during Claude Desktop SSH sessions. I assumed the SFTP log on the server would cover it. Is that enough?**

It isn't. The SSH server's SFTP log misses files that don't go through the server's SFTP service. In a Claude Desktop SSH session, Claude Code runs on the remote machine and reads and edits files there directly, so those operations are absent from the SFTP log. Some files that Claude Desktop itself reads, saves, and transfers are missing from it as well.

To record which files a session reads or writes, audit file access on the remote machine itself. On Linux, `auditd` is one example of a tool for this.